`CreateWorkspace`, `GetWorkspace`, `ListWorkspaces`, `UpdateWorkspace` and `ArchiveWorkspace` make up the provisioning-automation permission set on Claude Platform on AWS. All five are IAM actions in the `aws-external-anthropic` namespace. A CI/CD role allowed these actions can create and manage workspaces, but it has no inference permissions: neither `CreateInference` nor `CreateBatchInference` is in the set. The grant uses `Resource: "*"`, which the account-scoped `CreateWorkspace` and `ListWorkspaces` actions require.